**Role managers can lift their own mobile app block**

A person blocked from Claude Mobile apps by a custom role can undo that block if they are also able to manage roles in the Enterprise organization. Role management lets someone remove the restriction from any role, whether or not it covers them. The audit logs and the Compliance API both keep a record of these changes to a custom role's mobile app restriction.